A new controller at a publishing company is rebuilding several years of vendor records. She logs in to the Console with the Billing role, scrolls through the list of Claude API bills, and finds that the earliest ones she needs aren't shown. Her predecessor's mailbox, which received the original emails, no longer exists.

The route for this case is Anthropic's Support team. For older Claude API receipts and invoices that aren't available in the Console, the customer contacts Support for help accessing them. The two self-service options remain the first places to check: the Invoice history section of the Console, open to the Admin and Billing roles, and the registered billing inbox, where messages carry the subject line "Your receipt from Anthropic." With both exhausted, she downloads what the Console has and asks Support about the rest.